Two things are worth checking when you try to link a personal Microsoft account to Claude and nothing asks which account to connect. First, confirm that you're working in Claude on the web. Second, consider that a Microsoft 365 connection may already exist. Both checks apply to the Microsoft 365 connector on Free, Pro, Max, and Ultra plans, the plans on which it can connect a personal account's Outlook and OneDrive.